**The `awsRegion` option of TypeScript's `AnthropicBedrock`**

`awsRegion` is the constructor option that tells the TypeScript `AnthropicBedrock` client, from `@anthropic-ai/bedrock-sdk`, which AWS region receives Claude requests on Amazon Bedrock (`bedrock-runtime`). Set to `us-west-2` and combined with a `us.` model ID, it calls the US regional endpoint (CRIS):

```typescript
import AnthropicBedrock from "@anthropic-ai/bedrock-sdk";

const client = new AnthropicBedrock({
  awsRegion: "us-west-2"
});

const message = await client.messages.create({
  model: "us.anthropic.claude-opus-4-6-v1",
  max_tokens: 256,
  messages: [{ role: "user", content: "Hello, world" }]
});
```

For models numbered 4.6 or lower, install with `npm install @anthropic-ai/bedrock-sdk@0`. The latest SDK defaults to API version `2026-10-21`, which these models don't support on Bedrock, and such requests can return a 400 error.